Picture a Claude Platform organization with separate staging and production workspaces. A Message Batch submitted through the Batch API in staging can't be accessed by a request running in production. The same holds for a Skill created with the Skills API and for a file created with the Files API. Prompt caches stay apart too: on the Claude API, and on some cloud platforms, they are isolated per workspace. The reason for the first three is resource scoping, which limits each request to the resources of its own workspace.